A transcript viewer for a toxic-plants identification app renders conversations with Claude Fable 5.2. Its developer wants a divider reading "handed from one model to another" at each handoff and has been guessing at handoffs from changes in writing style.

The Claude API marks them. When a request uses the beta `fallbacks` parameter, which re-runs a declined request on another model, switch points appear in the response's `content` array as blocks of type `fallback`. There is one for each model that ran and declined this turn. `from.model` names the model that declined, and `to.model` names the one that continued:

```bash
echo "$response" | jq -r '.content[] | select(.type == "fallback") | "\(.from.model) declined; \(.to.model) continued"'
```

Sticky turns carry no `fallback` block even though a fallback model may serve them, so a turn without a divider proves nothing about who answered. A `fallback_message` entry in `usage.iterations`, paired with `stop_reason`, answers that.